The talking kiosk in a ski resort's lobby reads Claude's answers aloud. Once in a while it goes silent, even though the call to the Claude API raised no error. The kiosk's code passes the answer straight to its speech engine, and there was nothing to pass.

A declined request, called a refusal, is a 200 response. When the refusal comes before any output, `content` is an empty array. The two relevant fields look like this:

```json
{
  "content": [],
  "stop_reason": "refusal"
}
```

The fix is a matter of order. The code looks at `stop_reason` first and reads `content` only afterward. If the value is `refusal`, the kiosk can speak a prepared line of its own rather than reaching for an item in an empty array.